If a project's frontend build writes to something other than `dist/`, the find pattern in the preview workflow of Anthropic's archived long-horizon coding agent demo needs updating, because that workflow expects a `dist/` folder. It is the one that puts the frontend on S3 + CloudFront, and it is named `deploy-preview.yml`. Backend resources are handled separately by running `cdk deploy`, which is the task of `deploy-infrastructure.yml` in the same repository, anthropics/riv2025-long-horizon-coding-agent-demo.